Before moving to a custom user interface with the Zoom Meeting SDK on macOS, a developer should first validate the path for joining a meeting with the default UI. That sequence, default UI join path first and custom UI second, is advice from the partner-built Zoom plugin, a Claude plugin for planning, building and debugging Zoom integrations. It is written under "Practical guidance" in "Meeting SDK (macOS) Pointers", a file in the `anthropics/knowledge-work-plugins` repository.